**400 and 413 when validating a zipped plugin marketplace**

*What makes `validate_archive` fail outright?*

`POST /v1/organizations/plugin_marketplaces/validate_archive`, part of the Plugins API for Claude Enterprise organizations, checks a `.zip` of your marketplace directory. It answers `400` in these cases: the body isn't `multipart/form-data`; the `archive` part is absent, appears more than once, or isn't a file part with a file name; or you added another form field. Correct the request and resend it.

Size produces a different status. If the `archive` part or the body length that the request declares is above 32 MB, the response is `413`. Either trim the archive or validate the repository by URL with `validate_repository`, which reads public GitHub repositories. A correct call in the Python SDK looks like this:

```python
client = anthropic.Anthropic()

with open("marketplace.zip", "rb") as archive:
    report = client.organization.plugin_marketplaces.validate_archive(archive=archive)
```